A partner at a small fund is deciding whether to let junior staff run inbound opportunities through Claude. Before agreeing, he asks what Claude is actually told to do and what each deal gets measured against.

In the private-equity plugin of anthropics/financial-services, the `screen-deal` slash command gives Claude this instruction:

```
Load the `deal-screening` skill and quickly evaluate an inbound deal against the fund's investment criteria.
```

The command therefore points Claude to a separate piece, the `deal-screening` skill, and skills are one of the things that the repository's vertical plugins bundle alongside commands and data connectors. The yardstick is the fund's investment criteria, and the evaluation is meant to be quick. According to the repository's README, nothing in it constitutes investment advice and every output is staged for human sign-off, which leaves the decision on each deal with the partner's team.